**Q: I paused memory with three tasks and a chat still open. Does the pause only apply to new sessions?**

On recent versions it reaches open ones too. In Claude Desktop on third-party (3P), turning off **Use memory in sessions** in **Settings > Your Claude** and pausing affects started sessions according to the app version:

* In 19.9903.0 and later, the pause counts from the next message in every task and Chat conversation on the device.
* In 20.24353.0 or later, it also counts in a turn that is under way, except in a command or an upload that Claude had already begun.
* Before 19.9903.0, sessions that you started while memory was on can still read and save notes after the pause.